**Q: Which `constraints/storage.*` policies should I check before creating the EFS bucket, and what values?**

Two of them, and the requirements differ. For Enterprise Frontier Safeguards (EFS, in beta) customer-owned storage, where Sealed Safety Data lives in a bucket in your own Google Cloud project:

| Organization policy | Requirement |
| --- | --- |
| `constraints/storage.softDeletePolicySeconds` | Must allow 0 |
| `constraints/storage.retentionPolicySeconds` | Must not apply to the bucket's project |

So the soft-delete policy can remain in place as long as 0 is among the values it allows. The retention policy is stricter: the setup needs it not to apply to this project at all. If you change either one, allow up to 15 minutes for the change to take effect.